**Questions and answers on MCP configuration in Claude Code plugins**

These answers follow the server types reference in the plugin-dev toolkit's mcp-integration skill (anthropics/claude-plugins-official). MCP is the Model Context Protocol.

*Where should a plugin's server keep its data?* In `${CLAUDE_PLUGIN_DATA}`, which is a single folder for each plugin, shared by all projects and preserved across plugin updates. `${CLAUDE_PLUGIN_ROOT}` does not survive an update, so data should not be stored there.

*Must every server in a plugin be the same type?* No. One plugin-dev example combines three: a local database server over stdio (standard input/output), run with `node` from `${CLAUDE_PLUGIN_ROOT}` and given `--db-path ${CLAUDE_PLUGIN_DATA}/data.db`; a cloud API over SSE (server-sent events); and an internal HTTP service with a bearer token header.

*How can one entry serve both development and production?* Write the address as an environment variable, `"url": "${API_URL}"`, and give it a different value in each. The example uses `http://localhost:8080/mcp` for dev and `https://api.example.com/mcp` for prod.

*What changes when a local server becomes a hosted one?* A stdio entry such as this:

```json
{"local-server": {"command": "node", "args": ["server.js"]}}
```

is replaced, once the server is deployed, by an SSE entry (example URL):

```json
{"hosted-server": {"type": "sse", "url": "https://mcp.example.com/sse"}}
```

*And from HTTP to WebSocket?* Change `"type": "http"` to `"type": "ws"` and swap the `https://` URL for a `wss://` one. The stated gains are real-time updates, lower latency and bi-directional communication.